**Q: Our Claude Code self-hosted Agent Proxy runs in Kubernetes. I figured I'd edit the key in the existing Secret and test right away. Is that the right way?**

Use a new Secret, and hold the test until the rollout is done. The sequence for replacing the Agent Proxy key in a pod is:

1. Confirm that the cluster still meets both conditions required for running a proxy pod.
2. Put the key in a new Secret.
3. Point the pod at that Secret, and roll out the changed pod spec.
4. Wait for the rollout, then check the key with `claude self-hosted-agent-proxy doctor`.

Watch the downtime during the rollout. If the proxy stays down longer than a runner's lease, that runner can exit and interrupt its sessions.